**Q: Curious what happens if my CI fires off five webhooks through a channel while Claude is in the middle of a long task in Claude Code. Do they interrupt it, get lost, or what?**

They wait their turn. Events from a channel, the MCP server that pushes outside messages into a Claude Code session, queue into the session and are processed in order. When several notifications arrive while Claude is busy, they're delivered together on the next turn, and Claude handles them as a group.

Your five webhooks would therefore reach Claude as one batch, so don't design the server around the assumption of one turn per event. This queueing applies to a session that has loaded your server as a channel; if it hasn't, or organization policy blocks it, events are dropped silently. Channels are in research preview.